Sven, an administrator whose developers run Claude Desktop on Bedrock in a third-party (3P) deployment, heard that a developer had switched on an experimental way of working through a settings file. He wanted to know who could do that and how to hold it back until he had tried it.

The feature is Code Mode (experimental). Claude Desktop v18.57950.1 (2026-12-08) added it to local Code sessions and to Linux and Mac SSH hosts on Bedrock, Vertex AI or Foundry, for people who turn it on in `settings.json`. In that version, installs configured by a device profile or a server didn't get it. To keep it off elsewhere, Sven adds `REPL` to `disabledBuiltinTools`. Version 19.9903.0 (2026-12-10) later added Code Mode to managed installs under certain conditions, and the same `REPL` entry keeps it off there.